`/v1/sessions` is one of three endpoints to which the data handling status of Claude Managed Agents (beta) applies; the other two are `/v1/agents` and `/v1/environments`. None of the three is eligible for HIPAA. They are also not eligible for zero data retention (ZDR), apart from self-hosted Managed Agents under Legacy ZDR, which is ZDR eligible. That exception concerns ZDR only, while the HIPAA ineligibility covers all Managed Agents sub-features, outcomes included.